**`user.id` on session objects and the group member it points to**

`user.id` appears on local session objects and on user-owned remote session objects in the Claude Compliance API. Its value equals the `user_id` on records from List Compliance Group Members, so those two fields form the join between a group's members and their sessions. Agent-owned remote sessions are the exception. They carry a human's ID in `started_by_user.id` instead, and that ID is there only when one was recorded.